**Q: I thought plugins in Claude Desktop stayed at whatever version I installed, and that I'd be asked before new hooks ran. Is that still true for Code sessions in our third-party deployment?**

Not for every marketplace. Claude Desktop v7.37095.0 (2026-11-24) changed local Code sessions in third-party (3P) deployments to update plugins automatically from marketplaces that have auto-update turned on in Claude Code.

Two consequences are worth knowing. Updated hooks and MCP servers run from the next session without asking you. A plugin that has been withdrawn can also be removed, along with its saved data.

There is one exception: entries in `allowedPluginMarketplaces` aren't affected by this change. Check which of your marketplaces have auto-update on in Claude Code to see where it applies.